An app built on the Claude API defines its own tool for saving a document, and the model's input to that tool runs to many paragraphs. Rather than leaving the user to wait until the whole input is complete, the app can show the text as the model writes it. The feature that allows this on user-defined tools is eager input streaming, also known as fine-grained tool streaming. Because what arrives is not guaranteed to be valid JSON, the app handles malformed input before calling the tool, and it keeps whatever it shows early to reversible actions.